**When a whole Claude Code Desktop session takes on a subagent's restrictions**

An entire Claude Code session can end up using one subagent's system prompt and tool restrictions, not just a single task. This happens when three conditions hold: the session is a local Desktop session, the subagent is user-level (defined in `~/.claude/agents/`), and you picked it before your first message. The action that triggers it is typing `@` and selecting the subagent, which is an @-mention.